Four Anthropic-run features are among those whose own model calls sit outside Inference hooks, the Claude Enterprise check by an organization's AI security server: smart reports, Code Review (research preview), Claude Security scans (beta) and Claude Approvals (beta). These calls aren't governed requests, so the endpoint receives nothing for them, and the organization sees outcomes without transcripts. Claude Approvals evaluates GitHub pull requests and runs custom classifiers that repositories define; its tool calls, classifier prompts and pull request content all stay unsent.